The "OpenSciEd unit and lesson" step of the `k12-lesson-plan-creation` skill, in Anthropic's k12-teacher-skills repository, is the second step for Science lessons and makes two Learning Commons Knowledge Graph calls:

```
find_curriculum_lessons(caseIdentifierUUID=<uuid from step 1>, author="OpenSciEd")
find_materials_for_lesson(lessonIdentifier, materialSource=["activity"])
```

The UUID comes from the standard resolved in step 1. Between the calls, Claude is told to select the single most relevant lesson, matching on grade level first and then on closest topic.